**Q: So if I install Beauty Salon CRM by MakeBox, that becomes my client database, right?**

No. Despite the name, the Beauty Salon CRM by MakeBox plugin for Claude is not a CRM by itself. A CRM is the system that keeps client and appointment records, and the plugin works on top of one that you connect through MakeBox. There are two options: MakeBox CRM, or your own GoHighLevel. The plugin's role is to let a hair, nail, lash or barber salon run that connected CRM from the chat, for tasks such as viewing the day by stylist or booking and moving visits.